# Recipe: Fast First, Standard Backup With Claude's Refusal Fallback Middleware

**Problem.** You want Claude Opus 5.5 in fast mode, with Claude Opus 4.8 answering at standard speed whenever the first model refuses.

**Solution.** Use client-side fallback, in which SDK middleware performs the retry. In Python:

```python
from anthropic import Anthropic, BetaRefusalFallbackMiddleware

backups = [{"model": "claude-opus-4-8", "speed": None}]
client = Anthropic(middleware=[BetaRefusalFallbackMiddleware(backups)])

response = client.beta.messages.create(
    model="claude-opus-5-5",
    max_tokens=1024,
    speed="fast",
    messages=[{"role": "user", "content": "Explain how SQL injection is prevented."}],
)
print(response.model)
```

The printed name tells you which model served the response.

**Discussion.** The entry's `None` is a null `speed`, which drops the field from the retry. Two other choices behave differently. Leaving `speed` out makes the retry run at `"fast"`, which fails with a 400 error on a model without fast mode. Should that retry meet a 429 or 529 error instead, the middleware tries once more with `speed` removed. Writing `"fast"` on the entry gives up that second chance, since the entry remains fast only.

**Null in other SDKs.** The closest forms to Python's `{"model": model, "speed": None}` are TypeScript's `{ model, speed: null }` and Ruby's `{model: model, speed: nil}`. C# uses `new BetaFallbackParam(model) { Speed = null }`, and PHP chains `BetaFallbackParam::with(model: $model)->withSpeed(null)`. Java calls `.speed(Optional.empty())`, Rust supplies `Nullable::Null`, and Go sends `ExtraFields: map[string]any{"speed": nil}`.